An ID such as `marketplace_01HxQ3v9KpZ2mTn8RwLc4Ys7`, recognizable by its `marketplace_` prefix, identifies a marketplace holding Plugins in a Claude Enterprise organization. Alongside that `id` come a `name` that never changes while the marketplace exists, a creation time in RFC 3339 format under `created_at`, and an `owner`, which is either the organization or, for a personal marketplace, the member it belongs to. The Plugins API returns these from `GET /v1/organizations/plugin_marketplaces` in an object whose `type` is invariably `plugin_marketplace`.